**Which things that our sessions produced will still exist once the project is deleted through the Compliance API?**

Two kinds of output stay. The Compliance API's Delete project call on a claude.ai project in the new projects experience (Claude Enterprise) deletes the project along with its attachments, Claude's memory for it and its remote sessions, though some remote sessions can remain. What it leaves in place for certain is, first, any artifact that the sessions published and, second, any file that the sessions left on users' computers or on self-hosted runners. If a session published a chart and also wrote a build log to a runner, both are still there after the delete returns 200.